Quantifying health loss, both across places and over time, is the purpose attributed to the Institute for Health Metrics and Evaluation's Global Burden of Disease study. According to a connector listing in the Claude marketplace, no other effort of that kind is larger or more comprehensive. The listing making this claim is for IHME GBD, the connector through which Claude answers questions about the study, whose name is commonly shortened to GBD.